The `/goal` command in Claude Code sets a completion condition, a statement of what must be true for the work to count as finished. Claude then keeps working toward that condition without a prompt from you at each step. Whenever a turn ends, a model checks whether the condition holds. A judgment of not yet met makes Claude begin another turn, so control doesn't come back to you between steps.

```text
/goal all tests in test/auth pass and the lint step is clean
```